Which copy of the conversation should an agent's database hold once old tool results start getting cleared? The answer is the original one, with every message intact, and the application goes on submitting that same full history. The trimming takes place on the API's side in the step before the prompt is passed to Claude, so no syncing with an edited version is required. This is how context editing works, a Claude API beta turned on with the `context-management-2025-06-27` header.